A freelance assistant who helps a ceramics studio with its online shop is asked by the owner what outside service a new Claude add-on would talk to. The owner wants the name and the address before they install anything.

The add-on in question is Order Management for Etsy, a plugin in the Claude marketplace for handling Etsy orders in chat. Its listing shows one connector, meaning the component that links Claude to an outside service. That connector is called Makebox, and it connects to `mcp.makebox.ai`. The assistant can therefore give the owner both details: the name Makebox and the address `mcp.makebox.ai`. Alongside the Makebox connector, the plugin includes six skills for tasks such as adding tracking numbers, making packing lists and summing up a month of orders.